A developer is wiring a meeting-summary tool to Claude Managed Agents and parses the stream by hand. Small pieces of text arrive while the summary is being written, and she needs to know which message, and which part of it, each piece belongs to.

Those pieces are `event_delta` events from the event deltas feature (beta). For a previewed `agent.message`, they follow the `event_start` that announces the message, and each looks like this:

```json
{
  "type": "event_delta",
  "event_id": "sevt_01abc...",
  "delta": {
    "type": "content_delta",
    "index": 0,
    "content": {
      "type": "text",
      "text": "Here is the summary"
    }
  }
}
```

Two fields route the fragment. `event_id` identifies the event being extended, and `delta.index` identifies the content block inside it. The new text sits in `delta.content.text`, so she appends "Here is the summary" to block 0 of message `sevt_01abc...`.